The Bitsight plugin is an entry in the Claude marketplace that lets a user ask Claude about security ratings, vendor risk, findings, alerts, and threat intelligence. Questions are phrased in plain language. The plugin works through the Bitsight access that the user already has, and it relies on the Bitsight MCP server, which connects Claude to the organization's Bitsight data and the full Bitsight API.